**Different telemetry settings for agents in one process**

When two agents in the same process need separate OpenTelemetry settings, the Claude Agent SDK lets you pass the variables per call. Take care in TypeScript: the object you supply replaces the entire inherited environment, so `PATH` and `ANTHROPIC_API_KEY` are lost unless you spread `process.env` into it. Python does not need that step, because the supplied values are merged over what the process inherited. The setting is `options.env` in TypeScript and `ClaudeAgentOptions.env` in Python.

```typescript
options: { env: { ...process.env, CLAUDE_CODE_ENABLE_TELEMETRY: "1", OTEL_METRICS_EXPORTER: "otlp" } }
```